**Q: Which Claude models does the `output-300k-2026-03-24` header work with? I was about to add it to everything, including Claude Mythos 5.**

Add it selectively. `output-300k-2026-03-24` is a beta header for the Message Batches API, where it allows up to 300k output tokens on these models: Claude Opus 5.5, Claude Opus 5, Claude Sonnet 5.5, Claude Sonnet 5, Claude Haiku 5.5, Claude Opus 4.8, Claude Opus 4.7, Claude Opus 4.6 and Claude Sonnet 4.6. Claude Mythos 5 is not one of them. Its stated maximum output is 128K tokens, the synchronous Messages API limit. Even for the supported models, the 300k figure applies to Message Batches API requests that carry the header, not to synchronous calls.